A sales enablement trainer is writing a cheat sheet for reps who will run Reply.io campaigns from Claude. She wants the exact names of the operations that touch campaigns, so the sheet matches what the integration offers.

The tools listed for Reply.io MCP for Claude, the plugin that connects a Reply.io account to Claude, include these for sequences, Reply.io's term for such campaigns:

```
reply_add_sequence_steps
reply_add_contact_to_sequence
reply_archive_sequence
reply_assign_schedule_to_sequence
reply_assign_email_account_to_sequence
reply_assign_email_account_to_sequence_contacts
reply_change_sequence_owner
reply_change_status_in_sequence
reply_compare_sequence_performance
```

The names point to adding steps and contacts, assigning schedules and email accounts, changing an owner or a status, archiving, and comparing performance. Her sheet should keep the two email account tools apart, since one name ends in `_to_sequence` and the other in `_to_sequence_contacts`. It can also note that, according to the plugin's listing, Claude checks with the user before archiving a sequence or changing its owner.